**Prerequisites for the Claude Cookbook memory store guide**

The Claude Cookbook guide "Build agents that remember your users" (April 24, 2026) lists three prerequisites. The first is an Anthropic API key with access to the Claude Managed Agents beta, set as the `ANTHROPIC_API_KEY` environment variable. The second is Python 3.11 or later. The third is the Anthropic Python SDK in a recent release, because memory store methods require one. The guide's notebook installs version 0.91.0 or newer:

```
%pip install -q "anthropic>=0.91.0"
```

The SDK can also be installed with `uv add anthropic` or `pip install -U anthropic`.